Illegal content, malware, spam, and completely broken (non-functioning) servers are the only four grounds on which a Model Context Protocol server is taken out of the official registry at `registry.modelcontextprotocol.io`. A server that falls outside all four categories stays listed. This short list is the core of the MCP Registry Moderation Policy, which is permissive by design and governs the MCP Registry, currently in preview.